**Q: I've got one AnnData for RNA and another for proteins from my CITE-seq run. Should the proteins go in as extra columns next to the genes so totalVI can see them?**

No, totalVI expects protein data in the `obsm` slot of a single AnnData object. The totalVI reference in the scvi-tools skill of Anthropic's Bio-Research plugin copies the RNA object, places the protein matrix in `adata.obsm["protein_expression"]`, and keeps the protein names in `adata.uns["protein_names"]`:

```python
adata = adata_rna.copy()

adata.obsm["protein_expression"] = adata_protein.X.toarray() if hasattr(adata_protein.X, 'toarray') else adata_protein.X

adata.uns["protein_names"] = list(adata_protein.var_names)
```

The matrix is converted with `.toarray()` only if it has that method; otherwise it is stored as it is. Later steps read the names back from `uns` for protein quality control and plotting.